**An Admin API key cannot disable a federation rule for a workspace**

Holding an Admin API key is not enough to switch off a workload identity federation rule for a workspace in the Claude API, because the operation does not accept that kind of key. The credential it does require is an OAuth access token whose scope is `org:admin`. This requirement belongs to the endpoint called Remove Federation Rule Workspace, which is reached at `DELETE /v1/organizations/federation_rules/{federation_rule_id}/workspaces/{workspace_id}`.